A 400 error reading `messages.N.output_config: Extra inputs are not permitted` appears when a Claude Messages API request changes effort through a `system` message but omits the beta header. `N` is that message's index in `messages`. The feature involved, per-message effort, is in beta and needs an explicit opt-in. On Amazon Bedrock (`bedrock-runtime`) the opt-in belongs in the request body and not in a header:

```json
"anthropic_beta": ["mid-conversation-output-config-2026-07-01"]
```

On the other platforms, the required beta header value is that same string, `mid-conversation-output-config-2026-07-01`.